Phase 3 of Anthropic's How We Claude Code workshop, the Vite + React todo app in `phase-3-verify/`, is started with three commands: change into the folder, install with `bun`, and run the `dev` script.

```sh
cd phase-3-verify
bun install
bun run dev
```

The app is then served on http://localhost:5199, and its dashboard is at `/verify`.